**`onUserAudioStatusChanged` and related audio callbacks**

`onUserAudioStatusChanged` is the Zoom Video SDK for Windows delegate callback that fires on mute and unmute. Its neighbour `onUserActiveAudioChanged` fires when the active speaker changes, and `onHostAskUnmute()`, which takes no parameters, fires when the host asks the user to unmute. `onAudioLevelChanged` reports the audio level, a value in the range 0-9. All four belong to `IZoomVideoSDKDelegate`.

```cpp
void onUserAudioStatusChanged(IZoomVideoSDKAudioHelper* helper,
                              IVideoSDKVector<IZoomVideoSDKUser*>* userList) override {}
void onUserActiveAudioChanged(IZoomVideoSDKAudioHelper* helper,
                              IVideoSDKVector<IZoomVideoSDKUser*>* userList) override {}
void onHostAskUnmute() override {}
void onAudioLevelChanged(unsigned int level, bool bAudioSharing,
                        IZoomVideoSDKUser* pUser) override {}
```